**I'm turning old closed cases into eval examples. I assume I need to strip out the outcome before the agent sees them, right?**

Yes, and you should hide more than the outcome itself. Anthropic's article "Don't let infrastructure slow down your agent build" (December 14, 2026) says that when you run the agent on these examples, you should hide each case's resolution and also anything recorded after it, so the agent can't look up the answer. Before that step, the historical data is labeled and transformed into eval examples that follow the schemas you defined in advance, which are the agreed formats for test inputs and expected answers. Subject matter experts often provide input and feedback during that labeling work.